**Q: Why would a coding tool be useful to quants, of all people?**

Anthropic's guide "The AI Investment Firm" calls quantitative research a natural fit for Claude Code and gives three reasons. First, most of a quantitative researcher's work is writing and running code. Second, the data that researchers handle is structured. Third, the feedback loop is a backtest on historical data, meaning that an idea is checked by running it against past data. The guide treats quantitative research as part of an investment firm's front office, and it describes Claude Code working there on tasks such as coding signals, running backtests and replicating papers.